Marta administers Claude for a logistics company on Claude Enterprise. Colleagues keep asking for a particular integration from the connector directory, and she has been tallying those asks by hand in a spreadsheet. She wants a script that checks one integration and reports where things stand.

The Get Connector Request endpoint of the Claude API does this. Calling `GET /v1/organizations/connector_requests/{directory_connector_id}` retrieves her organization's Connector Request for one directory connector, an object that collects what current members asked for regarding that connector. She fills the path with the connector's directory listing ID, which begins with `mcpd_`, and sends the header `anthropic-beta: ce-connectors-2026-09-16`.

The endpoint belongs to the Connectors API, which is in beta and offered to Claude Enterprise organizations only. Claude Platform (Claude Console) organizations and organizations with HIPAA readiness enabled cannot use it.